**Rerunning a shell command after a sleep interrupted it**

Sana, a site reliability engineer, ran this from her terminal just before her laptop went to sleep:

```bash
claude mcp list
```

On waking, the output says an MCP server's connection timed out and that the computer slept or its clock changed while connecting. She has no interactive Claude Code session open, so there is no menu to reconnect from.

From the shell, the recovery is to run the same command again and keep the computer awake until the attempt finishes. This applies to `claude -p`, `claude mcp list`, and `claude mcp get`. The rerun can hit a second obstacle: the server may fail with a message that starts `Skipping connection (recent failure cached`. In that case Sana waits 15 minutes and runs the command once more. If the server connects, nothing needs fixing.